**If I flip a live conversation from Opus 5.6 to Fable 5.2 halfway through, does the new model see the earlier reasoning? I got no error, so I figure yes.**

The missing error is misleading. Claude Fable 5.2 can't read thinking blocks written by Claude Opus 5.6, and the Messages API drops them without raising an error. Any conversation that depends on its earlier reasoning should be finished on Claude Opus 5.6 (`claude-opus-5-6`) instead of being switched partway.

The reverse direction is different: moving a conversation from Claude Fable 5.2 to Claude Opus 5.6 keeps the reasoning. Don't carry over assumptions from Claude Opus 5.5, whose thinking blocks Claude Fable 5.2 does read.